A "contextualized chunk" is the unit that contextual retrieval stores. It consists of two things combined: the context snippet that Claude generated for a chunk of a document, and the original text of that chunk. In the RAG (retrieval-augmented generation) pipeline described in Claude Academy's "Claude with Amazon Bedrock" course, the contextualized chunk goes into both search indexes, the vector index and the BM25 index (BM25 is a keyword-based ranking method).